**What's the right way to make Claude reason harder, or less? And what if only one message in the chat needs it?**

Use effort for the general level. Effort is the Claude API setting that governs two things: how readily Claude starts thinking, and how deep it goes. Thinking is the working-out Claude does before it writes an answer.

- If the answers are shallow, raise effort.
- If routine requests are costing too much or taking too long, lower effort.

When a single turn is the exception, such as one tricky debugging question in an easy conversation or one trivial lookup in a hard one, steer the thinking from the prompt for that turn.